To get a customer into the main session even when the transfer message was missed, a custom waiting room built on the Zoom Video SDK needs a second place to find the transfer details, since the command channel that carries the message has no history replay. The partner-built Zoom plugin in anthropics/knowledge-work-plugins gives the remedy in its web troubleshooting guide: "Keep backend transfer state and allow customer to fetch transfer details after join."